Two colleagues at a nonprofit want a lasting place for their agent's notes; one works in a terminal and the other in a browser. Both can create a Claude Managed Agents memory store, the persistent store an agent reads and writes across sessions. With the preview `ant` CLI, the command takes a name and a description. The Code with Claude workshop "Agents that remember" names its example store "cwc-memory" and saves the ID:

```bash
MEM=$(ant beta:memory-stores create --name "cwc-memory" \
  --description "My CwC attendance and resources" --format json | jq -r .id)
```

In the Console, the browser user goes to `https://platform.claude.com/workspaces/<workspace>/memory-stores`, presses New Memory Store, and fills in the name and description. Searching by the ID or by the name brings the store up for viewing.